**Q:** I assume the main test on the balance sheet is simply that it balances. Is that how the 3-statement-model skill treats it?

**A:** Yes. In the 3-statement-model skill from Anthropic's anthropics/financial-services repository, the primary Balance Sheet check is that Assets = Liabilities + Equity, and it must hold for every period. Several other checks accompany it. The cash balance should match ending cash on the Cash Flow Statement. Working capital accounts should tie to their supporting schedules, and debt balances should tie to the debt schedule, in both cases only if such schedules apply to the template. Every item should also carry an appropriate sign, with assets positive and most liabilities positive.